To free a slot, the Owner of a courier company's claude.ai organization is about to revoke the older of two certificates, reasoning that older means unused. Dispatchers rely on Claude to query route assignments all day.

On an MCP tunnel in Claude Enterprise, age doesn't show whether a certificate authority (CA) is in use. A tunnel holds two CAs at most, and claude.ai shows **Limit of 2 certificates reached** at that point. Revoking a CA makes requests fail immediately on any install that still uses it, and they keep failing until an Owner adds that CA again or you replace it.

The Owner should work with the person who runs the tunnel stack, the deployed components of the tunnel, and revoke only a certificate that no install uses.